**Q: To be safe I planned to give our Linked billing operator's federation rule `org:admin` and leave the audience blank. Any objections?**

Drop `org:admin`. That scope covers the whole Admin API and shouldn't be added. The default scope, `workspace:developer`, is the one to keep: your back end needs it to create user profiles, check whether customers are linked, and unlink them.

A blank audience is allowed but has a consequence. It usually differs from the **Expected audience** that the app's **Client authentication** tab displays in the Claude Console. When the two differ, your back end needs two JWTs, because client authentication and the federation rule then expect different audiences. Linked billing is a Claude Platform beta, so these details can change.